**I keep seeing `2026-10-21` in connection with the Anthropic Rust SDK. What is that date?**

It's a Claude API version. Every request to the Claude API uses an API version, and `2026-10-21` is the one that the documented version of the Rust SDK sends.

Two version labels are in play, and they're easy to mix up. The API version, `2026-10-21`, goes with requests to the Claude API. The version of the `anthropic` crate is separate and follows SemVer (semantic versioning) as Cargo defines it. On the crate side, the Rust SDK is in beta, and minor releases before version 1.0 can include breaking changes.